A developer at a travel agency has spent a week rewording the prompt that has Claude draft trip itineraries. Each rewrite reads better to her, yet she cannot tell her manager whether the feature is dependable enough to launch.

She has been doing only half of the work. Building a reliable AI application with Claude depends on two complementary practices. Prompt engineering supplies techniques for writing better prompts, which is what her rewrites were. Prompt evaluation measures how well those prompts actually work, which is what her manager is asking about.

Her next step is to pair them. She keeps improving the itinerary prompt's wording, and she adds automated testing that scores each version, so the launch decision rests on measured results rather than on how the prompt reads.